Suppose the owner of a Claude-powered app asks for a specific fix during eval hill-climbing, and the fix looks too small to measure. It still runs, with a note in that round's status message that the effect will probably be indistinguishable from chance. Any other change that small should not get a round, whether an analyzer subagent proposed it or it was written directly, since luck would mostly settle whether it stays. The threshold being applied is the eval's noise floor, its chance variation in score.